Beatriz exports Claude Code conversations from VS Code to attach to design reviews. She wants them without the decorative spinner and turn-end words, and she has been deleting those by hand before sending each file.

Those words come from a built-in mod that can be turned off in `/plugin`. Claude Code 2.1.333 (November 30, 2026) changed the built-in verbs mod to also run in `-p`, the SDK, Desktop and IDE extensions. With that release, turning the mod off began to apply to conversations exported from VS Code as well. Beatriz updates to 2.1.333 or later, turns the verbs mod off in `/plugin`, and then exports the conversation from VS Code with that choice applied.